A multiplayer game server written in Rust gives its shopkeeper characters long conversations with players, and the requests grow with every exchange. The developer saw a Python sample where one object manages the turns and went looking for its Rust equivalent.

The feature is message threads, a Messages API beta in which the server briefly keeps the conversation. The Anthropic Rust SDK offers the `thread` request parameter but has no thread helper, so the game server does the helper's work itself:

1. Include the `message-threads-2026-08-12` beta header on every request.
2. Open with the full `messages`, `system`, `tools` and `"thread": {"type": "create"}`.
3. Send only new messages afterwards, without `system` or `tools`, using `"thread": {"type": "continue", "previous_message_id": "<previous response id>"}` with the latest `id`.
4. Keep every message, and after a 404 `thread_not_found` resend them all in a new create request.